**The agent keeps reporting that there's no code to work on, but every request to our self-hosted Claude Managed Agents server succeeds. We use our own sandbox image. Ideas?**

Check whether the worker starts through `cma-with-repositories`, the script that clones one session's repositories. Without it, the session simply runs with no repository, and your client gets no error, so nothing in the API responses points to the cause.

To fix the image, copy `image-build/with-repositories.sh` from the release archive to `/usr/local/bin/cma-with-repositories`, make it executable, and have it run before the worker starts by placing it in front of the worker's command:

```bash
cma-with-egress cma-with-repositories ant beta:worker run ...
```

An image that runs the archive's `kubernetes/sandbox/worker.sh` gets this prefix from that script.